Which of five dog photos was too large? A pet-adoption site passes them to Claude as web addresses, gets a refusal about image dimensions, and finds nothing pointing to the culprit.

All five image blocks carry `"transformations": {"oversized_image": "error"}`, which makes the Claude Messages API reject an image it would otherwise resize. How the rejection reads depends on how the image was supplied. Embedded base64 images are named by position, with a prefix like this:

```text
messages.0.content.0: image dimensions 1920x1080 exceed the maximum image size of a model named on this request ...
```

Images supplied by URL or file ID are checked once their bytes have been fetched. Their rejection carries the same message without the leading position, so it doesn't identify which one failed. If the site needs the position, it should embed the photos as base64.